The "Ship Your First Managed Agent" workshop in anthropics/cwc-workshops was tested with this version of the `anthropic` package:

```
anthropic==0.116.0
```

Its stub comments in `agent.py` give exact call shapes for Claude Managed Agents. If one of those call shapes disagrees with a newer SDK, AGENTS.md tells the coding agent to say so instead of guessing.